The client ID and the client assertion do different jobs for a Linked billing (beta) app on Claude Platform. The client ID is public and travels with every request to `auth.claude.com`, Anthropic's authorization server, the redirect to the customer approval page included. The client assertion is the proof that a request comes from the app: a short-lived JWT that the developer's identity provider issues to the back end. Anyone who intercepts an assertion can use it until it expires.